**Q: I'm about to undo an update to our self-hosted Agent Proxy for Claude Code. Does anything need to change on the runner side first?**

Yes. Before the rollback, reopen the runners' direct access to the Anthropic API. Be aware of what that opens: for as long as direct access is available, sessions can reach the Anthropic API directly too.

Runners that register directly have one more detail. Their sessions continue to go through the proxy, but they do so with tokens that also work without the proxy. The guidance for applying the runner egress rule covers when to close direct API access again.